Suppose an application built on the Claude Messages API learns, several turns into a session, that Claude needs a new system instruction, and the developer wants prompt caching to keep working on the turns already sent. On a model that supports it, such as `claude-opus-5-6`, the answer is to add a message with `role` set to `"system"` to the `messages` array, positioned where the instruction becomes relevant. This technique is called a mid-conversation system message, and it leaves the cached prefix valid.